**Can I opt out of the writing-speed note on Claude Opus 5.6?**

*Opus 5.6 gets a speed note added to its system prompt. Which parameter disables it? Or do I just omit the system prompt? And am I paying for those tokens?*

Neither approach removes it. The Claude API gives Claude Opus 5.6 a short note about its approximate writing speed on requests with or without a system prompt of your own, and there is no request parameter that switches the note off.

On cost, the text of the note is not billed. It does still take up room: the note counts toward the context window, and it counts toward any task budget that you have set. If you run close to either limit, remember that the note is part of the total.